Log output from a Rust MCP (Model Context Protocol) server belongs on stderr or in files. On a STDIO-based server, anything sent to standard output would corrupt the JSON-RPC stream. The recommended approach is a logging library that can write to those destinations, for instance `log` or `tracing`. Choosing the library is only half of the practice: its configuration should also keep output away from stdout.